A gap that shows up a second time in a proof is a signal to step back, because dividing the problem into cases can hide a single argument that covers them all. A confident wrong answer, meanwhile, ranks below honestly declining to answer, so the recommended words are "no confident solution". Both judgments belong to Anthropic's math-olympiad skill (repository anthropics/claude-plugins-official), which says of the first that "Three lines sometimes does what twelve pages couldn't."